**Diagnosing a missing or incomplete plugin in the Agent SDK**

A plugin may be missing from the `plugins` list on a TypeScript Agent SDK init message, or it may have loaded while lacking a part such as its hooks file. Either failure is reported on that same message, `SDKSystemMessage`, in `plugin_errors`. A session with no load failures has no such key at all. The field is part of the type from Agent SDK v0.3.283.

```typescript
import { query } from "@anthropic-ai/claude-agent-sdk";

for await (const message of query({ prompt: "Hello" })) {
  if (message.type === "system" && message.subtype === "init") {
    for (const err of message.plugin_errors ?? []) {
      console.error(err.plugin, err.message);
    }
  }
}
```